**New admin here: how can I test an `sshHostCommands` entry on just my laptop?**

*I don't want to push a create-a-machine command to the whole company's Claude Desktop before seeing it work once.*

Put the entry in your own user settings: `~/.claude/settings.json`, or `%USERPROFILE%\.claude\settings.json` on Windows. This example is for macOS and Linux:

```json
{
  "sshHostCommands": [
    {
      "id": "devbox",
      "name": "Dev box",
      "command": "acme-dev create",
      "startDirectory": "~/project"
    }
  ]
}
```

Swap `acme-dev create` for your own tool, since it's only a placeholder. The `startDirectory` value, `~/project` here, is the folder Claude Desktop selects on every machine that the command makes. Local sessions must be on for the **Create Dev box** item to appear.